**Does Zoom's CRC API have its own endpoint for a connector's private key?**

It does. The Zoom Conference Room Connector (CRC) API handles an API connector's private key at `/crc/api_connectors/{connectorId}/private_key`, and the Zoom plugin's reference in Anthropic's knowledge-work-plugins repository lists two operations there:

```
GET   /crc/api_connectors/{connectorId}/private_key
PATCH /crc/api_connectors/{connectorId}/private_key
```

GET retrieves the key, and its operation ID is `GetanAPIConnector'sprivatekey`, which contains an apostrophe. PATCH updates the key, with the operation ID `UpdateAPIConnectorPrivateKey`. Both belong to the Api Connector tag and account for two of its seven operations. The `{connectorId}` placeholder identifies the connector whose key you are reading or changing.